**Running a job only while holding the lock**

To let a single instance do a piece of work, the Zoom plugin's distributed meeting fallback architecture reference wraps that work in a lock with a 10,000 ms TTL (time to live). An instance that fails to acquire the key skips the work entirely, while the holder releases the key afterwards even when the work throws, because the release sits in `finally`:

```ts
const got = await lock.acquire(key, 10_000);
if (!got) return;
try {
  await fn();
} finally {
  await lock.release(key);
}
```

These lines form the body of the Redis-style skeleton `withLock(lock, key, fn)`.